# Reference: which Claude Code control changes what

Claude Code's appearance, keys and way of explaining are adjusted through separate controls.

| You want to change | Use |
| --- | --- |
| Light or dark mode | `/config` |
| Vim keybindings | `/config` → Editor mode |
| Claude's voice as it works | `/config`, output style |
| Prompt input color | `/color` |
| What a key does | `/keybindings` |
| Spinner verbs | Ask Claude |

**`/config`** holds three of these settings. Besides the theme and Editor mode, it sets the *output style*, which shapes how Claude communicates while it works. With Explanatory, Claude explains frameworks and patterns along the way, which suits a codebase that is new to you. With Learning, Claude coaches you through changes. Custom styles can be created when you want to adjust Claude's voice yourself.

**`/color`** is a built-in command that recolors the prompt input. Its main use is distinguishing sessions quickly when you have three to five of them open.

**`/keybindings`** remaps any key. Claude Code stores the result in `~/.claude/keybindings.json` and live-reloads those settings.

**Spinner verbs** are changed by asking. Tell Claude to customize them, and say whether the new verbs should be added to the default list or replace it:

```
> add some cooking verbs to my spinner verbs, keeping the defaults
```

Two files are involved here. Key mappings are stored in `~/.claude/keybindings.json`, whereas spinner verbs reach teammates when `settings.json` is checked into source control.